Nomura Research Institute (NRI) built a document review system on Claude in Amazon Bedrock that, according to Anthropic's case study, cut review times by 50%. The figure applies to complex Japanese business documents containing specialized terminology. NRI's client reported significant savings in work hours and said it plans to expand the system to more departments. The case study adds that the shorter reviews created more time for customer engagement.